A decision about whether one Claude model should consult another can go stale. Advice transfers only capability that the working model lacks, and whether it is worth paying for depends on how the two models' prices compare. New releases change the capability difference and the price ratio alike, so a verdict reached earlier may no longer hold. For that reason, every model release is the point at which to retest an executor and advisor pairing built with the beta advisor tool.